**Headers of Reveal Tunnel Token**

Reveal Tunnel Token (`POST /v1/tunnels/{tunnel_id}/reveal_token`) in the Claude API's Tunnels API lists three headers:

- `anthropic-version`: optional string
- `anthropic-beta`: optional array of `AnthropicBeta`
- `anthropic-workspace-id`: optional string

Although `anthropic-beta` is typed as optional, the Tunnels API requires it with the value `mcp-tunnels-2026-06-22`. The API is in research preview and may change without a deprecation period.